**What decides whether a background tool's output starts a new message or gets folded into the previous one?**

The deciding question is whether Claude has replied since you last stored results. In an async tool loop on the Claude Messages API, where slow calls first get a running result and a final result later, there are two cases:

- A response from Claude follows the last results: add a new `user` message for the new results.
- No response follows them: put the new results in that same message. If a call already has a result there, the newer one takes its place.

Suppose the last message says that `run_tests` is still running and no response was stored after it. The test summary then replaces that running result. Anthropic's Python tutorial implements the overwrite with a dict keyed by `tool_use_id`.